**`onOneWayAudioRawDataReceived`**

`onOneWayAudioRawDataReceived(AudioRawData* data, IZoomVideoSDKUser* user)` is the per-user raw audio callback of the Zoom Video SDK for Windows. It delivers audio from a specific user: `data` carries the raw audio and `user` identifies whose audio it is. The callback requires special setup. According to the Zoom plugin's raw audio capture guide, it is best for transcription per speaker.

```cpp
void onOneWayAudioRawDataReceived(AudioRawData* data,
                                   IZoomVideoSDKUser* user) override {
    // Audio from specific user
    // Best for transcription per speaker
}
```